The industries rubric was one of two that Travis Bryant of Anthropic used when scoring accounts with Claude Cowork; it covered the accounts outside mid-market tech. Its dimensions included knowledge-worker density, which Bryant says can be very high at law firms and lower in manufacturing because so many employees are on the shop floor. Another dimension was public AI commitments, measured by mentions on the company's open jobs page.